HIPAA eligibility and zero data retention eligibility are separate questions on Claude Platform, and on-demand tool discovery gets a different answer to each. HIPAA: not eligible. Zero data retention: eligible, subject to restrictions for Covered Models. The search happens on Anthropic's servers, which read the request's tool definitions in memory per call and retain none of it after responding. These terms describe the tool search tool as used on the `/v1/messages` endpoint.